**Q: Can every organization read Claude Academy enrollment data programmatically, or are there limits on who gets it?**

There are limits. The Admin API endpoint that Anthropic added on December 21, 2026 is for Claude Enterprise organizations, and it isn't available to organizations that have HIPAA readiness enabled.

For an eligible organization, the endpoint reports which members took which Claude Academy courses (academy.claude.com) and who completed them. That covers a use such as an internal report of course completions. Requests authenticate with an Enterprise Admin API key that carries the `read:academy` scope, so confirm that your key is of that type and has that scope before you build on the endpoint.